**Four mistaken beliefs about dynamic workflow runs**

These corrections apply to Claude Managed Agents (beta). A dynamic workflow is written by the agent, and a run carries it out in phases, using separate threads within the session.

*Belief 1: "The timestamps show why the run was slow."* Event timings record when each phase and thread ran. They do not show what the workflow made a phase or thread wait for. A long gap before a phase is visible in the events, but its cause may lie in the workflow's text, so a diagnosis from timings can point at the wrong thing.

*Belief 2: "Events say nothing about how the job was divided."* They say a good deal. `workflow_run.created` contains the names and descriptions of the run and its phases, and every thread shows the input it began with.

*Belief 3: "When the agent prints the workflow, I am looking at what executed."* The agent writes the text out again from its own context. The result is the agent's copy, and it should be described that way to anyone who relies on it. It is not a record of the run.

*Belief 4: "If the agent has lost the workflow, I can rerun the task and ask again."* The loss is real: after an `agent.thread_context_compacted` event on the session's primary thread, the agent may no longer hold the workflow. A rerun is no remedy, because a new run comes with a new workflow. What the agent prints afterwards would describe the second run and leave the first unexplained. In that situation, state that the workflow is unavailable and reason from the original run's events and threads.